Before anything is sent, a customer quote containing estimating detail is rewritten, and annotating it is not enough. The word "margin" in any form triggers rejection, as does a rate value or something multiplied from one, a pricing-rule description, or another customer's name. So do hours figures, low/expected/high ranges, variances, the rung or source of an hour, `probable_standard`, content from `cost_down_proposals`, and the cutting-data labels `plant_library`, `estimator_entered` and `fusion_default`. Claude is told to make this check on the quote block read by itself. "The outbound document check" in `shared/secret-config.md` gives the complete list used by quote-build, a skill in Anthropic's Claude for Manufacturing plugin.